**Our reporting jobs already go through batch on the Claude API. Do they count toward what batching could still save us?**

They don't. The savings ceiling for batch processing, meaning the most it could take off your bill, is 50% of spend on standard-tier traffic whose response no one is waiting on. Jobs that already run as batch fall outside it. So do requests with someone waiting for the answer, because batch adds latency. What remains is standard-tier work that can tolerate delay, and the ceiling is half of that spend. Two checks come before you quote a figure: confirm the batch discount on the Pricing page, and confirm that your platform supports batch, since first-party availability can't be assumed for platforms such as Bedrock, Vertex or Foundry.